Instant Website by WeInc, a Claude marketplace plugin for making business websites, puts a contact form on every site it makes. Call and WhatsApp buttons are added as well, but only when the user gives their numbers. When visitors send messages, those messages are emailed to the site owner and are also kept in the owner's WeInc account.